**Checking that old access setups were really retired**

After shutting down a legacy build system, Mei asked a teammate to retire the settings that let its tokens sign in to Anthropic. The ticket is marked done, but she would like proof beyond a checkbox.

Those settings are OIDC federation rules, which allow tokens from a federation issuer (a registered external identity provider) to authenticate as a service account, a user or an OAuth app. When a rule is archived, the Claude API's compliance activities feed records it with the type `platform_federation_rule_archived`.

```
GET /v1/compliance/activities?activity_types[]=platform_federation_rule_archived
```

In each result, `federation_rule_id` is the tagged ID of the archived rule, and the activity also has an `actor` field. Mei compares the returned IDs with the rule IDs in her ticket. She continues through the pages until `has_more` is `false`, because a short page does not mean the list has ended.